**`role_mappings_removed` on `org_idp_connection_deleted`**

`role_mappings_removed` is an optional array of objects on the `org_idp_connection_deleted` activity in the Claude Compliance API (GET `/v1/compliance/activities`). It lists the group-to-role mappings that were removed together with the identity provider connection. In each entry, `idp_group_name` is the name of the identity provider group that the mapping matched, `role` is the role that members of the group were given, and `organization_uuid` is the UUID of the organization that the mapping belonged to. `organization_uuid` is not set on events recorded before that field existed.